**Q: Finance asked me whether we pay for Claude's reasoning when we can't even see it. Responses show `"thinking": ""`. What do I tell them?**

Tell them yes. In a Claude Messages API response, an empty `thinking` field inside a `thinking` block means only that the request didn't ask for a summary of the thinking. The thinking itself is still billed as output. One multiple-choice request to `claude-opus-5-6` shows the effect: the visible answer was the single letter `C`, the `thinking` field was empty, and the usage read as follows.

```json
"usage": {
  "input_tokens": 95,
  "output_tokens": 31
}
```

If that output count is more than you want to spend, set a lower effort level, which uses fewer tokens.